`_browser_state(self, context)` is the method through which a Python driver for Claude's beta browser toolset reports browser state. Every driver needs this report, which lists all open tabs and what changed since the previous report. It returns a `BetaBrowserState` with `tabs` and `state_changes`. Each tab is a `BetaBrowserStateTabEntryParam` carrying `tab_id`, `title`, `url`, and a boolean `active`. Here `self.backend` is your own automation wrapper.

```python
def _browser_state(self, context: BetaToolsetCallContext) -> BetaBrowserState:
    return BetaBrowserState(
        tabs=[
            BetaBrowserStateTabEntryParam(
                tab_id=tab.id,
                title=tab.title,
                url=tab.url,
                active=tab.id == self.backend.active,
            )
            for tab in self.backend.tabs()
        ],
        state_changes=self.backend.drain_changes(),
    )
```